A language-tutoring app lets Claude look up a student's quiz scores with a tool. Once the scores show a beginner, the developer wants Claude to follow new instructions, such as using simpler vocabulary. The first attempt was to rewrite the original system prompt partway through the session.

With the tool runner, the beta SDK helper that executes Claude's tool calls in a loop, the supported approach adds instructions and leaves the old ones untouched. It works on models that support mid-conversation system messages and tool changes. The application takes over the message history, meaning it manages the messages in place of the runner's automatic append, and then appends a system message after that turn's tool results.

Rewriting the original prompt is risky for two reasons. A message thread, which the runner uses by default where available, doesn't allow it. On models with preserved thinking, the next request can get a 400 error.